A generated database password contains an apostrophe and a backslash, and the developer of a fitness coaching service is unsure how to write it before upgrading self-hosted Claude Managed Agents. His connection string is the `key=value` kind, with the database name after the password.

The upgraded server starts only if passwords are placed and quoted correctly, no matter which release he comes from. Three locations are allowed: after the username in a URL, in the `password` key, or in `PGPASSWORD`. The text `password=` must never sit inside another value.

In a `key=value` string where another key comes after `password` or `sslpassword`, the password goes in single quotes, and each quote or backslash within it gets a backslash in front. For the example password `it's\ok`:

```text
host=db.example.com user=cma password='it\'s\\ok' dbname=cma
```